Mapped network drive support for the Cowork sandbox was added in Claude Desktop v1.25927.0 (2026-08-04) for third-party (3P) deployments. It mounts Windows mapped network drives into the sandbox, so shell commands and document processing can work with the files stored on them. The release also fixed a bug in which a mapped network-drive folder added mid-session was rejected with a message to use the folder picker.